**Finding a Bedrock memory store's label, contents note and custom key-value pairs**

Someone who wants to know what an Amazon Bedrock memory store (a named container for agent memories) is called and what it holds can read three attributes in the public beta Anthropic Terraform provider. The label meant for people is `name`. A free-text account of the contents is `description`; if none was set, the value is an empty string. Key-value pairs kept for one's own purposes are in the Map of String `metadata`. All three belong to the `anthropic_beta_bedrock_memory_store` data source.